**Q:** I'm halfway through filling in a template and there are #DIV/0! errors all over it. I figure that's normal until the rest of the inputs are in. Am I right?

**A:** You are, provided those formulas reference cells you haven't populated yet. Anthropic's 3-statement-model skill, in the anthropics/financial-services repository, says to expect temporary errors such as #REF! and #DIV/0! from pre-built formulas until all inputs are complete. When a formula produces an unexpected result, the skill's advice is to trace its precedents, meaning the cells it draws on, to find missing or incorrect inputs. It also warns never to delete rows or columns without first checking for formula dependencies across all tabs.